A biotech data scientist maintains one analysis script for two projects: a pilot of about 6,000 cells and an atlas of about 250,000. Training fails to converge, and he wonders whether the same settings can suit both.

Among its fixes for training that doesn't converge, the troubleshooting guide in the scvi-tools skill of Anthropic's Bio-Research plugin advises adjusting the scVI model's size to the size of the data. Small data, under 10k cells, gets a smaller model: 10 latent dimensions (`n_latent`), one layer (`n_layers`) and a `dropout_rate` of 0.2. Large data, over 100k cells, can use a larger model with 30 latent dimensions and two layers. His pilot falls in the first group and his atlas in the second.

```python
# Small data (<10k cells): smaller model
model = scvi.model.SCVI(adata, n_latent=10, n_layers=1, dropout_rate=0.2)

# Large data (>100k cells): can use larger model
model = scvi.model.SCVI(adata, n_latent=30, n_layers=2)
```